An online shop drafts product descriptions with the Claude API while merchants watch the text fill in. The drafts run long, and the developer is ready to pay extra for speed.

Fast mode is the paid latency lever she has in mind. A task's time on the Claude API is approximately:

```
task time = calls × time to first token + output tokens ÷ output speed + everything else
```

Fast mode acts on the middle term. Producing fewer output tokens, thinking tokens included, shrinks that same term and adds no cost, so it deserves consideration alongside the paid option.

Asking `/claude-api latency-optimize is fast mode worth it for us?` gets an answer for her code, with cost set beside gain and such no-cost alternatives named afterward. "Adds no cost" refers to dollars only: shorter output can change the answers, so the project's eval has to show that quality held.